No reply to discard, no output tokens billed and an unambiguous purpose are the three advantages of the current method for filling the Claude API prompt cache ahead of traffic. The method is a request with `max_tokens: 0`, which supersedes the `max_tokens: 1` workaround. The cache write itself is still charged as usual. In this Python SDK example, add the thinking and effort settings that real traffic uses.

```python
client.messages.create(
    model="claude-opus-5-6",
    max_tokens=0,  # replaces the older max_tokens=1 workaround
    system=[{
        "type": "text",
        "text": SYSTEM_PROMPT,
        "cache_control": {"type": "ephemeral"},
    }],
    messages=[{"role": "user", "content": "warmup"}],
)
```